The WebSocket protocol extensions in the UI State and Components Specification, an undated design spec for the email agent demo in the anthropics/claude-agent-sdk-demos repository, add three message types. Two travel from server to client: `ui_state_update`, which carries a created or updated UI state (persistent, structured application data), and `component_instance`, which tells the chat to render a React component. One travels from client to server: `component_action`, sent when a component triggers an action. The spec describes a planned design and is not a record of shipped behavior.